**Timing of a `failed` result for async tool calls**

A `failed` result, which closes an async tool call early on the Claude API, needs no request of its own once the application has stopped working on the conversation. It is stored in `messages` and becomes effective the next time that conversation is sent. For a conversation that continues while a single call is ended, the result goes out in the next request. One case has separate rules: a last response that holds a server tool call or an MCP connector call with no result follows the handling for requests with server tools.